**What do the ✓, ⚪ and ✗ marks mean in the employment-legal integration check?**

They are the three states that the cold-start-interview skill, part of the employment-legal plugin in Anthropic's claude-for-legal repository, uses for each integration. A ✓ means connected and tested. The ⚪ mark means configured but not verified; it applies when Claude has no way to probe the connector, and it comes with a one-line how-to for confirming it in MCP settings. An ✗ means the integration was not found, and the report names the manual alternative the feature falls back to and explains how to connect. Anyone who sets up a connector later can refresh the check by running:

```
/employment-legal:cold-start-interview --check-integrations
```